**Is there a way to get Indian Railways information inside Claude without opening another app?**

Yes. RailCore is a connector listed in the Claude marketplace on claude.com, and it answers Indian Railways questions directly in the conversation. It draws on both live data and timetable data. Through it, Claude can report a train's running status, show station boards, list trains between stations, look up seats and fares, give coach positions and check PNR status. RailCore also keeps saved trips and sends alerts. It is an independent service with no affiliation to IRCTC or Indian Railways, and it cannot book, cancel or pay for tickets.